For a nonprofit's grant-research assistant, the developer wants to borrow someone else's conclusion about how hard Claude should work on each report. On research tasks, Anthropic's results for the effort parameter, which governs thinking, tool calling, and self-verification, point in different directions.

On DeepResearch Bench II, Claude Fable 5.2 scored 3.3 points higher at `high` ($4.82 USD per task) than at `low` ($1.49 USD), for 3.2 times the cost. At `medium` it did not score measurably higher than at `low`. Claude Opus 5.5 lost far more on DRACO, scoring 13.3 points lower at `low` than at `medium`.

These are different models on different benchmarks, so they show that the answer varies without explaining why. The developer should measure the model being shipped, running two or three effort levels on real grant queries in separate sessions.